A percentage belongs between 0 and 100, yet bounds like these never reach the Claude API as schema keywords when sent through the Claude PHP SDK. In structured outputs, where Claude's reply follows a JSON schema, the bounds end up as text added to the property's description, and the SDK tests the returned number against them. This treatment applies to `minimum`, `maximum` and `multipleOf`, the numeric arguments of the `#[Constrained]` attribute.

```php
#[Constrained(description: 'Battery charge in percent', minimum: 0, maximum: 100)]
public int $charge;
```